**Q: Claude's Code Review flagged some things on my PR earlier. Now the check says "Code review found no issues". So there's nothing else to read, right?**

Not quite. On the **Claude Code Review** check run, the title **Code review found no issues** means this review ran to the end and posted no findings. Your pull request had an earlier review, though, and in that situation there is one more place to look. Open the review body, which is the text of the review Claude left on the pull request, and see whether it gives a count of findings the review omitted. Those are findings that Code Review left out rather than posted. That extra look applies when the pull request was reviewed before.